Oskar's grant-writing tool emails the draft to the client as soon as the first grading round ends. Several clients received versions that the agent went on to rewrite.

The tool runs on Claude Managed Agents on Amazon Bedrock (beta header `managed-agents-2026-04-01`), where each outcome evaluation cycle finishes with a `span.outcome_evaluation_end` event. An end event closes one cycle, which is not always the last. The verdict in its `result` field decides that. `needs_revision` means the criteria were not met and another cycle follows. The other four verdicts are terminal, with no further evaluation cycles: `satisfied`, `max_iterations_reached`, `failed` and `interrupted`.

Oskar's fix is to keep waiting whenever `result` is `needs_revision`. A terminal verdict alone is not success either, since only `satisfied` means the criteria were met.